Before making any claim about what triggers an overnight plant report, Claude is directed to `shared/scheduling.md`. A match that depends on an unapproved normalization calls for `shared/approval-gates.md`. Ahead of building the page, the file to load is `reference/compute-engine.md`, which explains the contents of `pulse_model.json` and the labelling of each of its parts. All three loading rules are set by `morning-plant-pulse`, the overnight reporting skill of Anthropic's Claude for Manufacturing plugin.